**`response.usage` after a Skills request**

`response.usage` holds the token counts of a Skills request in the Anthropic Python SDK, where `response` is the return value of the beta call `client.beta.messages.create`. The Claude Cookbook notebook "Claude Skills for financial applications" (October 15, 2025) reads two fields from it, `input_tokens` and `output_tokens`, and prints them after a request that uses Claude's Excel, PowerPoint or PDF skills.

```python
print(f"Token Usage: {response.usage.input_tokens} in, {response.usage.output_tokens} out")
```